**Trace context in the Model Context Protocol: SEP-414**

SEP-414, titled "Document OpenTelemetry Trace Context Propagation Conventions", is a Standards Track proposal for the Model Context Protocol (MCP). It was created on 2025-04-25 by Adrian Cole, sponsored by Marcelo Trylesinski, and reached Final status.

Its subject is how OpenTelemetry (OTel) trace context travels with an MCP message. The answer it records is the `_meta` field: the OTel semantic conventions for MCP specify `_meta` as the carrier for W3C Trace Context keys, and SEP-414 writes that convention into MCP's own documentation. The MCP C# SDK and other implementations were already working this way when the proposal was written.

A convention that was already in use still needed a proposal because it had been documented elsewhere, but never as an MCP specification. Putting it in the specification makes existing and new implementations interoperable and keeps differing interpretations from appearing. It also lets SEPs that depend on the pattern be completed, along with SDKs both inside and outside the MCP organization.

SEP-414 only adds documentation of existing conventions to the MCP specification, and it is backward compatible.

Final status affects how the proposal should be read. SEP-414 is preserved as a historical record of the design as it was accepted, and protocol changes made after finalization are not reflected in it. Authoritative requirements come from the current MCP specification and its changelog.